Every morning Olu dispatches several background jobs in Claude Code, and all of them need the same extra folder, the same MCP servers and the same model. Setting these up job by job is tedious, and he sometimes forgets one.

He can pass the options once when opening the `claude agents` dashboard. In Claude Code 2.1.143 (May 15, 2026), `claude agents` accepted two groups of flags.

The first group, `--add-dir`, `--settings`, `--mcp-config` and `--plugin-dir`, applied both to the dashboard and to background sessions dispatched from it.

The second group, `--permission-mode`, `--model`, `--effort` and `--dangerously-skip-permissions`, set defaults for sessions dispatched from the view.

Olu launches `claude agents` with `--add-dir` for the shared folder, `--mcp-config` for the servers and `--model` for his model, then dispatches his jobs from there.